# Comparison: GL-to-Subledger and Intercompany Reconciliation

Two of the reconciliation types described by the reconciliation skill in Anthropic's finance plugin (`finance/skills/reconciliation/SKILL.md` in anthropics/knowledge-work-plugins) differ in what they compare and in why their balances disagree. GL stands for general ledger.

| | GL to subledger | Intercompany |
|---|---|---|
| Balances compared | GL control account and the detailed subledger | Entity A's receivable from Entity B and Entity B's payable to Entity A |
| Expected result | Totals should match if posting is real-time | Balances net to zero on consolidation |
| Data pulled | Period-end GL balance, plus the subledger trial balance or detail report for the same date | Intercompany receivable/payable balances for each entity pair |
| Number of steps | Four | Five |
| Final step | Investigate differences such as posting timing, unreflected manual entries or interface errors | Verify that elimination entries are correct for consolidation |

Between the comparison and the final check, the intercompany process has two further steps: identifying and resolving differences, and confirming that every intercompany transaction is recorded on both sides.

**Causes of GL-to-subledger differences.** The skill lists manual journal entries that reach the control account but not the subledger, subledger transactions still waiting to be interfaced to the GL, batch posting timing, GL reclassifications made without a subledger adjustment, and interface errors or failed postings.

**Causes of intercompany differences.** Here the list is a transaction booked by one entity but not the other (a timing matter), different FX rates at each entity, misclassification between intercompany and third-party, disputed amounts or unapplied payments, and period-end cut-off practices that vary across entities.

For either type, the skill says that qualified financial professionals should review the reconciliation before sign-off.